A podcast production tool feeds long transcripts to Claude and asks for detailed show notes. The developer assumed that an oversized job would be refused up front, so he only handles errors. Instead, one request succeeded and the notes ended partway through.

The Claude API accepts a request when input plus `max_tokens` is larger than the context window. If generation then reaches the limit, it stops, and the response has a `stop_reason` of `model_context_window_exceeded`. Thinking, meaning Claude's reasoning before it answers, uses the window as well.

He should make two changes. After each call, the tool checks `stop_reason` for `model_context_window_exceeded` and treats such notes as incomplete. Before each call, it uses token counting, which measures a conversation before it is sent, to see how much of the window the input takes.